An admin at a drone surveying firm invalidated the root certificate behind Claude's access to flight logs after a credential showed up in a shared screenshot. The developer wonders whether recovery has its own special runbook. For a Claude Enterprise MCP tunnel with a revoked certificate authority (CA), recovery is the ordinary replacement procedure for what was supplied at deployment (no certificate, a CA and its key, or a server certificate), with three changes.

If a connect token leaked, the new token is deployed before anything else. The step that revokes the old CA is skipped. And the setup token cleanup still happens: when the procedure uses a setup token, an Owner (Owner or Primary Owner) revokes it, and on Helm the developer deletes the `tunnel-setup` Secret as well.